An epidemiology instructor wants real examples for a class on how side effects come to light after a product reaches the market. She needs public reports of harm involving medicines, vaccines and medical equipment, plus cases where products were pulled back.

The Arca Life Sciences plugin for Claude, listed as Arca FDA, Trials & PubMed, has a section of coverage for drug safety and pharmacovigilance (the monitoring of a product's safety in use). It includes adverse events through FAERS, VAERS and MAUDE, vaccine adverse events, drug recalls, device recalls and post-market surveillance. Each result cites its original source, which lets her students trace an example back. She should tell the class that the plugin searches only the records Arca mirrors, not complete coverage of every database, and that its output is research material rather than medical advice.